**Filling in the capability badges on a model picker**

A no-code workflow builder shows a small badge beside each model, and the developer has hard-coded "always reasons" on every Claude entry. A reviewer asks whether that label is accurate for all of them.

Adaptive thinking lets a model decide how much to think, steered by the effort parameter. Anthropic lists it as "Adaptive (always on)" for Claude Mythos 5, Claude Fable 5.2, Claude Opus 5.6 and Claude Sonnet 5.6, so the badge is correct for those four.

Claude Haiku 5.5 is the exception. It is listed as "Adaptive", with no "always on" attached, and its badge should say only that it has adaptive thinking. The Claude Mythos 5 entry deserves one more note, because that model is available only to organizations verified through Anthropic's verification programs.